# How to Review What Claude Builds for You on Claude.ai

When Claude produces an app, code, a document or an interactive tool, the output is called an artifact. Anthropic's AI Fluency Index, a February 2026 study of 9,830 Claude.ai conversations, found that 12.3% of them involved artifacts and that people behaved differently in them. The steps below draw on those findings.

1. **Give direction at the start.** Users in artifact conversations already tended to do this. Compared with non-artifact conversations, they were more likely to clarify their goal (+14.7 percentage points), specify a format (+14.5), provide examples (+13.4) and iterate (+9.7).

2. **Add the evaluation that tends to get skipped.** The same users were less likely to identify missing context (-5.2 points), check facts (-3.7) or ask the model to explain its rationale (-3.1). When the artifact arrives, ask three things: is it accurate, is anything missing, and does the reasoning hold up?

3. **Treat the first response as a starting point.** The study defines iteration and refinement as building on earlier exchanges to refine your work, instead of accepting the first answer and moving to a new task. Conversations of this kind showed an average of 2.67 additional fluency behaviors, roughly double the 1.33 of non-iterative ones.

4. **Spend follow-up turns on scrutiny.** The association between iteration and fluency was especially pronounced for evaluating Claude's outputs. Users questioned Claude's reasoning in 17.9% of iterative conversations and 3.2% of the others, a 5.6x difference. They identified missing context in 22.8% against 5.7%, a 4x difference.

For a project plan that Claude has drafted, a follow-up might read: "Explain why you ordered the phases this way. I haven't told you our team size, so which parts would that change?"